**A Zoom Meeting SDK session in Electron, from first call to teardown**

The preflight runbook for Meeting SDK Electron, part of the partner-built Zoom plugin in Anthropic's knowledge-work-plugins repository, sets an order for an Electron app that embeds Zoom meetings. This timeline follows that order and places the runbook's related checks beside each stage.

**Stage 1: Initialize.** The app initializes the SDK and registers its event handlers.

**Stage 2: Authenticate.** The SDK session or token is authenticated. One of the runbook's quick probes, which are short confirmation tests, applies here: init and auth should succeed before a join or start is attempted.

**Stage 3: Join or start.** The app joins or starts the meeting or webinar with credentials appropriate to the user's role. The matching probe is that the join/start flow completes once on the target platform without stale state.

**Stage 4: In the meeting.** The app handles in-meeting events along with network and media state updates. Changes in meeting or session state should be correlated with the identity and role of the participant. Reconnect and waiting-room transitions need explicit handling. Callback, promise and event handlers are kept idempotent, so that running one again does not produce a duplicate action. A third probe confirms that the core media controls for audio, video and share respond to the expected events.

**Afterward: Clean up.** Beyond its four numbered lifecycle steps, the runbook asks that the app leave the meeting and release SDK resources cleanly, and that listeners and subscriptions be removed when the component or app is torn down.

**Before the next release update.** The team re-checks the quarterly version enforcement windows.